**Q: I scrolled way up in a Claude Code conversation in fullscreen mode. How do I get back to the newest output and have it follow along again?**

Press Ctrl+End. It runs `scroll:bottom`, which jumps to the latest message and re-enables auto-follow. Going the other way, Ctrl+Home runs `scroll:top` and jumps to the start of the conversation.

These actions belong to Claude Code's `Scroll` keybinding context, which is available when fullscreen rendering is enabled. The mouse wheel is handled in the same context: `wheelup` is bound to `scroll:lineUp` and `wheeldown` to `scroll:lineDown`, which scroll up or down one line. All four defaults can be changed in `~/.claude/keybindings.json`.